After each run, a genealogy research app exports what every subagent did so that hobbyists can reread how a family line was traced. The export script makes one request for the subagents and one request per subagent for its history, and it treats each response as complete.

That assumption is unsafe in Claude Managed Agents (beta). Threads are the per-subagent event streams of a multiagent session, and both list endpoints the script uses are paginated:

```
GET /v1/sessions/{session_id}/threads                      ListThreads
GET /v1/sessions/{session_id}/threads/{thread_id}/events   ListThreadEvents
```

ListThreads lists the session's threads, and ListThreadEvents lists the past events of one thread. A full export has to read every page of the first call, then every page of the second for each thread. The Python and TypeScript methods are `client.beta.sessions.threads.list` and `client.beta.sessions.threads.events.list`.